Two days of cloud work are blocked out on the calendar of an engineer at a patent-search service: provision storage, link it to Anthropic, build the safeguarded workspace. Then the account managers mention that each client firm, without exception, will keep its own encryption key and its own storage.

That arrangement removes the work. When all of a platform's customers hold their own key and bucket, the Claude Platform setup for offering Enterprise Frontier Safeguards (EFS) drops step 3, connecting the platform's bucket, and step 4, creating the workspace that has EFS on. The Organization Admin still does steps 1 and 2: accepting the EFS terms in the Verification Portal and checking for the **Configure** button on the Claude Console's Programs page. The shortcut requires that *all* customers are on this path; one exception means the skip no longer applies.